**Printing a Claude response that mixes thinking, tool calls and text**

*What's a clean way in Python to log everything that comes back? Reading `.text` on each item doesn't seem right once tools and thinking are involved.*

Each kind of content block in a Claude Messages API response keeps its data in a different field. Iterate over `response.content` and branch on `block.type`. This Python SDK snippet assumes a tool whose input has an `id` property:

```python
for block in response.content:
    match block.type:
        case "thinking" if block.thinking:
            print(f"[thinking] {block.thinking}")
        case "tool_use":
            print(f"[tool_use] {block.input['id']}")
        case "text":
            print(f"[text] {block.text}")
```

Thinking blocks carry `block.thinking`, tool calls carry their arguments in `block.input`, and text blocks carry `block.text`. The `if block.thinking` guard skips thinking blocks with empty text. To have thinking text to print, request `thinking={"type": "adaptive", "display": "summarized"}`.